A web designer is building a page in Anthropic's style and needs exact values for text and backgrounds before touching any highlight color. The brand-guidelines skill in the GitHub repository anthropics/skills, a set of instructions for giving work Anthropic's look-and-feel, lists four main brand colors as hex codes, each with a role. Dark, `#141413`, is for primary text and dark backgrounds. Light, `#faf9f5`, is for light backgrounds and for text placed on dark. Mid Gray, `#b0aea5`, is for secondary elements, and Light Gray, `#e8e6dc`, is for subtle backgrounds. Following those roles, the designer can set `#141413` text on a `#faf9f5` page, swap the two for a dark banner, give a quiet side panel `#e8e6dc`, and use `#b0aea5` for less important elements.